**Claude Code: on-demand code loading**

Claude Code loads its code on demand, meaning code is loaded when it is needed and the whole bundle no longer stays in memory. Anthropic's changelog puts the resulting saving at roughly 40 to 70 MB of memory per session. This change to the CLI appears in the same changelog entry that announced smaller native downloads for Claude Code, titled "Claude Code's native downloads are smaller, and it uses less memory."